**Q: I turned on `disableBundledSkills` in Claude Code, and now `/plugin-authoring` has vanished as well. I thought skills from built-in plugins weren't covered by that setting.**

They are covered as of Claude Code 2.1.359 (January 5, 2027). That release changed `disableBundledSkills` to also turn off skills that come in built-in plugins, and `/plugin-authoring` is one of those skills.

The environment variable `CLAUDE_CODE_DISABLE_BUNDLED_SKILLS` got the same change, so using it in place of the setting has the same wider effect. If `/plugin-authoring` or another built-in plugin's skill is missing, check both the `disableBundledSkills` setting and the `CLAUDE_CODE_DISABLE_BUNDLED_SKILLS` variable, because either one turns those skills off.